The code-review plugin is listed in the Claude Code plugin marketplace. It runs on-demand reviews locally, before code is pushed. This makes it a separate option from Code Review for Claude Code, the Team and Enterprise plan feature that analyzes GitHub pull requests and posts its findings as inline comments on the affected lines.